**Worked example: finding out what blocked a tool call in Claude Code**

A team collects OpenTelemetry events from Claude Code and uses auto mode, the permission mode in which a safety classifier checks tool calls. Some calls are being blocked, and the team wants to know whether the classifier or a permission rule is responsible.

**Step 1.** They confirm with `claude --version` that machines run 2.1.301 (October 15, 2026) or later. That release added `classifier_verdict` and `permission_mode` to `tool_decision` events, which is what makes classifier decisions distinguishable from permission rules.

**Step 2.** For classifier blocks they want the name of the built-in rule that matched. The field for this is `classifier_category`, from the same release, and it is conditional on one variable:

```bash
export OTEL_LOG_TOOL_DETAILS=1
```

**Step 3.** An engineer proposes trying another classifier model through `CLAUDE_CODE_AUTO_MODE_MODEL`, added in 2.1.302 (October 16, 2026). The variable selects the model for the client-side classifier only. For sessions that use server-side auto mode it leaves the model untouched, so the experiment makes sense only where the classifier is client-side.

**Step 4.** Another engineer asks about tracing. Version 2.1.301 put OpenTelemetry tracing guidance into Claude Code's `claude-api` skill, and that guidance includes setting up trace destinations with the `ant` CLI. The team turns to that skill for the tracing setup.